To try the MCP Inspector's experimental connect-once client without installing anything, pass the package to `npx -p` and name the bin:

```bash
npx -p @modelcontextprotocol/inspector mcpdo --help
```

For a permanent setup, `npm install -g @modelcontextprotocol/inspector` installs the package globally, which provides `mcpdo` alongside `mcp-inspector`. When a question comes up about which commands or flags exist, the complete and authoritative answer comes from running `mcpdo help` or `mcpdo <command> --help`.